A user who asks a follow-up question expects the agent to remember the earlier turns. A Claude Agent SDK agent launched with a separate `docker run` per prompt cannot do that, as every run opens a new session with none of the prior conversation. Chat-shaped agents therefore need a process that stays alive, takes further messages and picks up the correct session for each one. The Claude Cookbook recipe "Hosting your agent" builds this for its Python research agent under the name hybrid mode, or Tier 1b.